**Withdrawing a write tool once the editing phase is finished**

A coding agent on Claude Sonnet 5.6 completes its edits and should only review from here on. New instructions can go in as a system message added partway through the conversation. Taking away the write tool needs more care: leaving it out of the next request is treated as an edit to earlier turns, and where that produces no error, Claude Sonnet 5.6 might still try to call the tool. Changing tools mid-conversation is a beta capability, and the way to remove one is a `tool_removal` block, also in beta.